To have Claude Tag reach Cloud Storage through a Google Cloud connection, the admin lists `storage.googleapis.com` among the hosts Claude may call. A host like this one isn't specific to the organization, because every Google Cloud project is served from the same Google API hosts, and that deserves thought before the list is set. Three kinds of name qualify: `googleapis.com` itself, its subdomains, and subdomains of `clients6.google.com`. The list goes in the **Allowed Google hosts** field.